Message Batches does not accept `max_tokens: 0`. On the Claude API, that value marks a pre-warm, a request that runs prefill to write the prompt cache and generates no output. Placing it inside a Message Batches request results in an `invalid_request_error`. A pre-warm therefore goes out as its own request outside any batch, for example through `client.messages.create` in the Python SDK.